**Q: My QuickBooks sync hangs sometimes. If that happens in the middle of a business-pulse run, I expect it'll keep retrying or make me reconnect before I get anything. Yes?**

No, the skill rules out both. The business-pulse skill in Anthropic's small-business plugin tells Claude never to block the pulse on a single bad integration: when a connector errors or returns no data, Claude is to record that internally and move on. QuickBooks has its own fallback. If it returns an unexpected state, such as account not connected, sync pending or an empty response, Claude is told to mark the Cash section "n/a — QuickBooks unavailable" and proceed, without retrying and without asking you to reconnect.